The Claude apps gateway has a small deployment footprint: it runs as a single stateless container deployed on Linux, and a PostgreSQL database backs it. The customer runs that container on its own infrastructure. From there the gateway, Anthropic's control plane for Claude Code, holds the upstream credential, authenticates developers, distributes and enforces managed settings, and reports per-user usage.